`deniedMcpServers` takes priority over `allowedMcpServers` in Claude Code. The first setting lists MCP servers to block, and the second is the allowlist of MCP servers that users can add. A server that matches an entry in both lists remains blocked. With the settings below, the `filesystem` server does not load:

```json
{
  "allowedMcpServers": [{ "serverName": "filesystem" }],
  "deniedMcpServers": [{ "serverName": "filesystem" }]
}
```